# Worked Example: Summarizing a Quiet Slack Channel

This example follows the opening steps of `summarize-channel`, a command of the partner-built Slack plugin in Anthropic's GitHub repository anthropics/knowledge-work-plugins. The command lives in `partner-built/slack/commands/summarize-channel.md` and carries the description "Summarize recent activity in a Slack channel". Suppose a user runs it on a hypothetical channel and passes `#design-review` as the argument.

**The argument arrives.** The command receives the channel name through `$ARGUMENTS`, which here holds `#design-review`. Its instructions say to strip any leading `#`, so the working name becomes `design-review`. A user who had typed `design-review` without the symbol would reach the same name.

**Claude looks up the ID.** The first numbered step directs Claude to the `slack_search_channels` tool to find the channel ID for the provided name. The step repeats the rule about the symbol: the leading `#` comes off before the search is run. Claude therefore searches for `design-review`.

**Claude reads the messages.** Once the ID has been found, the second step calls for `slack_read_channel`, which Claude uses to read recent messages from the channel. The default limit is 100 messages.

**The channel turns out to be quiet.** Imagine that the read shows almost nothing recent in `design-review`. The command's last step covers this case:

> "If the channel has very little recent activity, say so and note the last time a message was posted."

Claude's reply would then tell the user that `design-review` has had very little recent activity and would give the time at which the most recent message was posted.